**Q: How should non-test code in anthropic-sdk-go wait or send on a channel? And what about contexts?**

The repository's `REVIEW.md` reports `time.Sleep`, or a channel send outside a `select`, as Important in non-test code. To wait, use a timer in a `select` that also has this case:

```go
case <-ctx.Done()
```

A channel send goes in a `select` with `ctx.Done()` too. On contexts, the review rules for the Anthropic SDK for Go flag `context.Background()` or `context.TODO()` in a function that has a `ctx`. When work must outlive cancellation, it uses `context.WithoutCancel(ctx)`.